# Decision guide: which IDs to store for Claude Agent SDK file checkpointing

File checkpointing in the Claude Agent SDK restores files to a checkpoint identified by a UUID, using `rewindFiles()` in TypeScript or `rewind_files()` in Python. Two questions settle what your app has to keep.

## Which checkpoint UUIDs?

A checkpoint exists for each prompt that your app sends to start a turn, and its identifier is that user message's `message.uuid`.

- **You want a full undo.** Keep the first user message's UUID. Rewinding to it returns the tracked files to their original state, which covers most use cases.
- **You want intermediate states.** Store several checkpoint UUIDs and rewind to whichever one you need.

In both cases, leave out user messages that carry tool results. They have UUIDs too, but those are not restore points.

## Do you need the session ID?

The session ID (`message.session_id`) is optional, and timing decides whether you need it.

| When you rewind | Session ID | What to do |
| - | - | - |
| While still processing messages | Skip it | Call the rewind method immediately |
| After the stream has completed | Capture it | Resume the session, then rewind |

The later rewind has three requirements. Resume the session with an empty prompt, which opens the connection. Turn checkpointing on again in the resumed session's options. Make the rewind call, with the checkpoint UUID, from within the response loop.

An app with an "undo this run" button that appears once the agent finishes therefore stores the first checkpoint UUID and the session ID. An app that aborts mid-run after a failed validation needs only a checkpoint UUID.